Developers at a travel-booking company use Claude Code through Claude Enterprise. Their platform engineer would like coding prompts and responses left unstored, and she has heard that the company's API arrangement might already take care of it.

Claude Enterprise usage falls under its own offering, named ZDR for Claude Code on Claude Enterprise. ZDR stands for zero data retention: prompts and responses are not stored at rest after the response returns, except where needed to comply with law or combat misuse. This offering is separate from the Legacy ZDR arrangement for the Claude API, which covers Claude Code used with a Commercial organization's pay-as-you-go API keys.

Coverage applies when Anthropic has enabled the offering for the organization. The engineer can find how to request enablement, and which features are disabled, at code.claude.com/docs/en/zero-data-retention.